Minimum standards that individuals can't undo require managed settings whose hard-deny rules no local user can override; config files kept per developer and a policy doc run on the honor system fall short. Growing code volume poses a separate problem, since vulnerabilities can ship if checks don't scale along with it. The good answer there is automated security review with human approval of high-risk changes, not "The model is trained to write secure code." Both criteria for evaluating coding agents come from Anthropic's "The enterprise guide to securing coding agents" (November 23, 2026).